How much a Zoom OAuth permission allows, and for whom, can be read from its name. Full access including delete is written `resource:master`, read and write access is `resource:write`, and read-only access is `resource:read`; all three apply to the current user alone. To give the same level of access over all account users, `:admin` is appended, producing `resource:master:admin`, `resource:write:admin` and `resource:read:admin`. These scope patterns are laid out in the scopes reference of the partner-built Zoom plugin for Claude in anthropics/knowledge-work-plugins.